`/clear` in a local Claude Code session also closes browser tabs. Tabs that Claude opens belong to the session, as do any other tabs in the Chrome tab group that the Claude in Chrome extension creates for them. On `/clear`, Claude Code closes the tabs still tied to that session, open pages included. Two exceptions apply. Your pages stay open if an agent in the session, such as a background subagent, is still running on your machine. In VS Code with Claude Code v2.1.347 or later, an existing tab you picked from the `@browser:` list stays open.